**Slow reports from one-at-a-time lookups**

An operations analyst named Tomás has a Claude agent that fetches expense records for one person, waits for the model, then fetches the next. The quarterly report drags as the team grows.

Programmatic tool calling (PTC) on the Claude API addresses this, because Claude writes code that invokes tools from the code execution environment without a model round trip per call. In the Claude Cookbook PTC tutorial of November 24, 2025, `claude-sonnet-4-6` wrote this Python to request everyone's Q3 expenses in parallel:

```python
expense_tasks = [
    get_expenses({'employee_id': member['id'], 'quarter': 'Q3'})
    for member in team_members
]

expenses_results = await asyncio.gather(*expense_tasks)
```

The `team_members` list came from an earlier `get_team_members` call. The parallel calls reached the client application together, as multiple `tool_use` blocks in a single API response. Tomás's client should expect such a batch, run each requested tool, and send the results back.